A platform team starts its Claude Code runners on demand instead of keeping them running. After restricting the runners to a gateway, the team's newest engineer asks what rules apply to the component that launches them.

That component is the orchestrator, used for on-demand runners, and it has its own rules in a Claude Code self-hosted Agent Proxy setup (public beta). Outbound, the orchestrator needs the Anthropic API on port 443, DNS, and whatever the team's platform needs to start runners. If the team limits its egress, other destinations are blocked.

Inbound, the orchestrator accepts only probes and monitoring on its health port, which is 8080 unless `--health-port` is set. Other inbound traffic is blocked. These rules apply whether it runs on a VM or in a pod.